**Q: What's `[CITE: ...]` in a litigation-legal draft?**

It is a placeholder for a legal authority. The `litigation-legal` plugin in Anthropic's claude-for-legal repository puts this inline marker in skill outputs and drafts, in this form:

```
[CITE: specific cite needed]
```

Counsel either fills in the authority or confirms it before the document is sent. The marker is one of three that the plugin uses, alongside `[VERIFY: ...]` for unconfirmed facts and `[SME VERIFY: ...]` for judgment calls. The plugin's README treats all three as action items rather than disclaimers, so a draft with an open `[CITE: ...]` is not final.